**Q: `fallbackState` from inside middleware, PHP. How? And can I tweak the options there for the next attempt?**

Add an optional third parameter to your middleware. The Anthropic PHP SDK passes in the request's `Anthropic\RequestOptions`, an object that merges the client's options with those of the specific call:

```php
use Anthropic\RequestOptions;
use Psr\Http\Message\RequestInterface;
use Psr\Http\Message\ResponseInterface;

$middleware = function (
    RequestInterface $request,
    \Closure $next,
    ?RequestOptions $options = null,
): ResponseInterface {
    // read options such as fallbackState here; do not modify them
    return $next($request);
};
```

Don't tweak it. Every middleware in the chain and every retry of that request shares the same object, so treat it as read-only and use it only to look values up.